**Anthropic-schema client tools**

Anthropic-schema client tools are a category of client tool in the Claude API, and the bash tool and the text editor tool are examples. Each is declared in the request's top-level `tools` parameter by a `type` value that is versioned by date. The fields accepted alongside that `type` are specific to each tool, so what one of these tools takes should be checked for that tool individually.